**"Local scope" versus local settings in Claude Code**

"Local scope" for Model Context Protocol (MCP) servers is a different thing from Claude Code's general local settings, despite the shared word. Local-scoped MCP servers, which load only in the project where you added them, are stored in `~/.claude.json` in your home directory. General local settings use `.claude/settings.local.json`, which sits in the project directory.